`ant profile list` and `ant profile activate` bracket an admin session in the Claude Platform `ant` CLI. Run the first before signing in to a Claude Console organization with the `org:admin` scope: it prints your profiles and puts an asterisk on the active one, which you should note. Run the second, with that name, after the admin work is over. Switching does not delete the admin profile's credential, which remains on disk.

```bash
ant profile list
# ... admin work ...
ant profile activate default   # if default was the active profile
```